**One spare for each configuration**

When some sessions need one group of MCP servers or plugins and other sessions need another, a single spare Claude Code process can't serve both kinds. The TypeScript Agent SDK fixes options like `plugins`, `settingSources`, `canUseTool`, `hooks`, and `mcpServers` at the moment the alpha `prewarm()` function (v0.3.282 or later) starts the spare. The remedy is to prewarm a distinct spare per set of values, since those options are beyond the reach of `claim()`, the method that later assigns a spare to its session.